**Q: Do I need to list `code_execution` in my `tools` array so that web fetch can cut down the pages it returns? I don't want to forget a dependency.**

You don't need to add it for that. The feature you're describing is dynamic filtering, which exists in the Claude API's web search and web fetch tools. With it, Claude filters results inside the code execution environment before they reach the context window. Code execution is what powers the filtering, but the API provisions the code execution that the request needs automatically whenever dynamic filtering runs. With `web_search_20260209`, `web_fetch_20260209` or later in the request, that code execution also adds no charge beyond standard token costs.